A procurement manager hands the IT team a contract with special rates for Sonnet 4.6 and a further 15% off everything. The team wants Claude Code's reported costs to reflect both terms.

The managed `modelPricing` setting (Claude Code v2.1.242 or later) has two optional fields. A `multiplier` alone gives a flat discount or markup, an `overrides` map alone gives per-model rates, and both can be set together, as in this `managed-settings.json`:

```json
{
  "modelPricing": {
    "multiplier": 0.85,
    "overrides": {
      "claude-sonnet-4-6": {
        "input": 2.4,
        "output": 12,
        "cacheRead": 0.24,
        "cacheWrite": 3
      }
    }
  }
}
```

The row sets this organization's contracted Sonnet 4.6 rates in USD per million tokens. The multiplier then reduces every figure by 15%, the Sonnet row included. A team whose row already contains its full discount should keep in mind that the multiplier still applies on top.